**Q: Are calls to the Compliance API itself logged, or only things users do in Claude?**

They are logged. A `compliance_api_accessed` activity is generated automatically for each Compliance API request and appears in `GET /v1/compliance/activities`. It records:

- `request_id`: the identifier returned in the response's request-id header
- `request_method`: "DELETE", "GET", "POST", "PUT" or "unspecified"
- `status_code`: the HTTP status code, as a number
- `url`: the URL that was requested, with generated file IDs redacted
- `request_body`: the serialized JSON request body, optional and nullable

If your client saves the request-id header from each response, you can match its calls to these records by comparing that value with `request_id`.